At a publishing house, two department heads both want every Claude tool on Monday. Tobias, the Claude Enterprise administrator, needs a fair way to say yes, no or not yet.

Two main considerations guide which surfaces a group gets. (A surface is a place where members use Claude, for example Claude chat, Claude Cowork or Claude Code.) The first is whether the surface changes the group's daily work. The second is whether the organization's rollout objective calls for holding a surface back, either to pilot Claude with one team first or to wait on a review before a group gets it.

Tobias asks both questions about each request. The web team writes code every day and nothing in the objective delays it, so Claude Code goes on that group's role. The copy editors write no code, so their request fails the first question.